Where should a word count or a "use bullets" rule go when Claude is given an XML template to follow? It can go inside the tag it applies to. A developer who wants a 30-word strategy, a 50-word overview and bulleted weaknesses writes each requirement as that element's content:

```text
<overview>A 50-word summary.</overview>
<weaknesses>- Bullet points</weaknesses>
<strategy>A 30-word strategic response.</strategy>
```

Text used this way is placeholder text, and it lets an example format carry content, length and style guidance field by field.